The Conclusions section of the internal-investigation skill's memo template, in the employment-legal plugin of Anthropic's claude-for-legal repository, is a table with the columns Issue, Finding and Basis. Each issue receives a finding of Sustained, Not Sustained or Inconclusive, and the basis for it is given in one sentence. Below the table, the template states: "Findings are based on a preponderance of the evidence standard."